**Starting Claude Code without Chrome browser integration**

Claude Code has an integration with the Chrome browser, and a particular session can be run without it. A developer who wants the integration off for the work at hand disables it at launch, and the choice applies to that session. The flag for this is `--no-chrome`, added directly to the `claude` command:

```bash
claude --no-chrome
```